Roughly a dozen bars is the cutoff: at that count or below, each bar should carry its value as a label. A reader uses axes and gridlines to follow a trend, and they are not meant for reading off exact numbers. This default for value labels is given by the graphing skill in Anthropic's claude-tag-data-viz plugin, found in the GitHub repository anthropics/claude-tag-plugins.